**Q: Any hard numbers from Gambit Robotics' use of Claude?**

Anthropic's customer case study on Gambit Robotics, the maker of a Claude-powered kitchen device, gives three headline results. First, Gambit achieved about 97%+ successful recipe parses across its pipeline with Claude. In the device, Claude reads a recipe and pulls out its ingredients, steps, times and temperatures. Second, the company wrote 90% of its code with Claude Code. Third, the team had a working prototype within days of first integrating Claude. Co-founder Nicole Maffeo commented on that last result: "Claude made it possible to go from idea to working behavior remarkably fast."